A lead-and-helpers design already powers a shipping company's port-conditions briefings, and the developer wonders how much more a visible timer could shave off. Anthropic's DRACO results for Claude Opus 5.5 at `medium` effort give a reference point; DRACO is a benchmark of 100 rubric-scored research tasks.

Before any prompt change, the team took about half the single agent's time on the typical task and scored 3.3 points lower (95% interval 2.1 to 4.6 lower). Anthropic then added a time-matters sentence to the task and each helper's brief, plus an elapsed-time clock such as `[elapsed 252s]` before every request. The team's typical task took 17% less time at 20% lower cost, and its score was 1.6 points lower (95% interval 0.3 to 2.8 lower).

The lead rarely started helpers in these runs, so the numbers mostly reflect the lead working alone.